**I keep switching to the PostHog web app while coding. Is there a way to reach my analytics from Claude Code instead?**

Yes. The PostHog plugin, listed in the Claude plugin marketplace on claude.com, connects Claude Code directly to your PostHog analytics platform. Once it is set up, you can reach PostHog analytics, feature flags, experiments, error tracking and insights from the AI coding tool itself. You put the request in plain language, for example "Show me my feature flags" or "What errors happened in the last 24 hours?", and Claude makes the PostHog API calls on your behalf.